Some failed deletes in the Compliance API recover after a wait and others never will, even though both kinds return the same 503 and the same `deletion_not_run` error code. This applies to `DELETE /v1/compliance/apps/projects/{project_id}` on a project in the new projects experience and to `DELETE /v1/compliance/apps/chats/files/{claude_file_id}` on one of its files. A recoverable failure calls for exponential backoff and patience, because it can continue for a while. An unrecoverable one repeats on every retry, so the client should give up. The response header that separates them is `x-should-retry`: `true` for the first kind, `false` for the second.